When client circumstances warrant it, a financial advisor should be able to reject what an AI agent recommends. That override capability is one of four implementation requirements for handling real-time risk. The other three are fail-safe defaults that prioritize customer protection over operational efficiency, clear escalation pathways for situations that are complex or ambiguous, and transparent reasoning that professionals can validate and explain to their clients. The list is from "Building AI agents for financial services," published by Anthropic on October 30, 2025.